Trying several versions of an agent's configuration goes interactively when the settings are edited in a visual interface ahead of any programming. Anthropic provides that interface for Claude Managed Agents inside the Claude Console. It is called the Console agent builder, its status is beta for all models, and its address is https://platform.claude.com/workspaces/default/agents/create/.